Claude Platform on AWS lists eleven models for Resumable Messages, a Messages API beta that continues a long response from the point where it stopped by means of a resumption token. They are Claude Fable 5.2, Claude Fable 5.1, Claude Fable 5, Claude Opus 5.6, Claude Opus 5.5, Claude Opus 5, Claude Opus 4.8, Claude Sonnet 5.6, Claude Sonnet 5.5, Claude Sonnet 5 and Claude Haiku 5.5. The Claude Mythos family has no entry on this platform's list.